# How to archive a Managed Agents agent through the Claude API

Managed Agents agents are archived with the Archive Agent endpoint, `POST /v1/agents/{agent_id}/archive`. The endpoint is part of the beta Claude API.

**1. Find the agent's ID.** The URL has one variable part, `agent_id`, a string that uniquely identifies the agent you want to archive. Agent IDs look like `agent_011CZkYpogX7uDKUyvBTophP`. Store yours in a shell variable called `AGENT_ID`.

**2. Choose the headers.** Archive Agent defines three headers, and all three are optional:

- `anthropic-version` takes a string.
- `anthropic-beta` takes an array of `AnthropicBeta` values.
- `anthropic-workspace-id` takes a string.

Anthropic's example requests set the first two, pairing `anthropic-version: 2026-10-21` with the beta value `anthropic-beta: managed-agents-2026-04-01`. The example for `api.anthropic.com` leaves the workspace header out.

**3. Send an empty POST.** The agent is named in the path, so the call carries no JSON payload. The curl command below states the empty body with `Content-Length: 0` and passes the API key as a bearer token:

```bash
curl https://api.anthropic.com/v1/agents/$AGENT_ID/archive \
    -X POST \
    -H 'Content-Length: 0' \
    -H 'anthropic-version: 2026-10-21' \
    -H 'anthropic-beta: managed-agents-2026-04-01' \
    -H "Authorization: Bearer $ANTHROPIC_API_KEY"
```

The last header is in double quotes so that the shell expands `$ANTHROPIC_API_KEY`. The other headers hold fixed values and use single quotes.

This command targets the Claude API at `api.anthropic.com`. Claude Platform on AWS and Google Cloud (Anthropic managed) use other hosts and other credentials for the same operation.